The Thomson Reuters MCP connector links Claude to CoCounsel Legal. Anthropic's article "Claude for the legal industry" describes CoCounsel Legal as a fiduciary-grade system for end-to-end drafting, research, review and validation across all major practice areas, serving as an AI assistant for high-stakes legal work. According to that description, it is grounded in Westlaw primary law, Practical Law guidance, KeyCite and the user's own documents, and its outputs are transparent and verifiable.